Auto mode in Claude Code has a server-side check for tool calls, and version 2.1.319 changed who can re-enable it. Once the user has switched that check off outside the project, neither the project's settings files nor a plugin can switch it back on. Before this release, either of those two could turn the check on again despite the user's choice.